**How to run `/claude-api build-eval`**

The `claude-api` skill provides the command `/claude-api build-eval` for building an eval, meaning a repeatable measurement of whether a Claude-powered application works. The command conducts an interview with you. It is meant to end in an eval that you can run and trust, and not in a document that discusses evals.

**1. Start the command, optionally with an argument.** The interview opens by asking what you want to measure. Text typed after the command counts as your answer to that first question:

```
/claude-api build-eval the ticket summarizer
```

**2. Click through the structured questions.** Decisions arrive through `AskUserQuestion`, a tool that presents multiple-choice questions. One call holds up to four related questions, each with two to four options. The recommended option comes first and carries the label "(Recommended)". The tool adds a free-text "Other" choice automatically, so you can write your own answer. In a headless run the tool may be unavailable, and the interview then asks one short question at a time.

**3. Give two explicit approvals.** The workflow always pauses on the eval inputs and on the grading method. At each pause it states a proposal and waits for a clear yes from you; silence does not count. These two sign-offs are the only places where you reply in prose instead of clicking.

**4. Open the report.** Expect short chat updates with a one-line headline and the path to `report.html`. That file is where you review individual cases, prompts and per-case scores.